`BetaClaudeTagBundlePlugins` is the object returned by Get Bundle Plugins, the beta Claude API endpoint that reports which Plugins a Claude Tag Bundle holds. It has three fields. `type` is always `"bundle_plugins"`. `bundle_id` is a string with the Bundle's identifier, starting with `capp_`. `plugin_ids` is an array of strings, each one a Plugin's identifier.

```json
{
  "bundle_id": "capp_011CZkZjLP1cWxj5EtMmdgbq",
  "plugin_ids": [
    "plugin_01JyHfbRkZvD1gW7oTqXc3Ne"
  ],
  "type": "bundle_plugins"
}
```